A developer starting a new MCP tunnel integration needs two things: a WIF token with the scope `workspace:manage_tunnels`, and the beta header `anthropic-beta: mcp-tunnels-2026-06-22`. Both go with requests to `/v1/tunnels` on the Claude API. That route takes over from the deprecated Admin API call that returns a tunnel's connection token, `POST /v1/organizations/tunnels/{tunnel_id}/reveal_token`, known as Reveal Tunnel Token, which is scheduled for removal when its migration window closes.